**Is a `closed` sandbox fully sealed?**

*My self-hosted Claude Managed Agents sandboxes on Kubernetes use `egress.mode: closed`. No internet, no DNS, so nothing can leak and I'm done?*

Not quite, because data can still get out in this mode. Closed sandboxes can reach your servers and the dispatcher, the component that gives each session its pod. Code that carries its own key or token for your server can therefore store data on that server.

Two checks belong before any real agent work. First, confirm that pings are blocked, since some network plugins let them bypass network policies. Second, keep sandboxes off cluster DNS, because lookups can carry data out. Afterward, read about the mode's remaining limits in the documentation that ships in your release archive.